Priya's company keeps its code on GitLab, and she keeps switching to the browser to see whether her merge request is still a draft or has gone green.

Claude Code 2.1.234 added a GitLab merge request badge to the footer and statusline. It reads MR !N, where N is the merge request number, and it has draft, pending and green states. Two conditions apply: the repository needs a GitLab remote, and the `glab` command-line tool has to be authenticated.

The release before it, 2.1.233, had already brought GitLab merge request URLs to two other places. The `--worktree` flag accepts them, and so does the `claude agents` view, which displays merge requests as `!N`.